**Python, Messages API, chunks already split. Does my question go in a separate message from the document?**

Both fit in one user message: its `content` list holds the `document` block first and then a `text` block with the prompt. Here is a request to `claude-opus-5-6` with the Anthropic Python SDK, using a custom content document, in which each text block is one citable chunk:

```python
client = anthropic.Anthropic()

response = client.messages.create(
    model="claude-opus-5-6",
    max_tokens=1024,
    messages=[{
        "role": "user",
        "content": [
            {
                "type": "document",
                "source": {
                    "type": "content",
                    "content": [
                        {"type": "text", "text": "First chunk"},
                        {"type": "text", "text": "Second chunk"},
                    ],
                },
                "title": "Document Title",
                "context": "Context about the document that will not be cited from",
                "citations": {"enabled": True},
            },
            {"type": "text", "text": "Summarize this document."},
        ],
    }],
)
```

The `context` string describes the document and is not cited from, so anything that should be citable belongs in the chunks.